**Worked example: comparing three Claude models in one Batch API run**

Meridian, a fictional engineering consultancy in a Claude Academy example, has an eval of 50 cases, each a project report plus its expected answer. It compares Claude Haiku 4.5, Claude Sonnet 5 and Claude Opus 5, so the batch holds 50 × 3 = 150 requests.

**Submitting.** In this Python code, `MODELS` holds the three models and `CASES` holds the 50 cases. Every request pairs a `custom_id` label with a `params` object.

```python
batch = client.messages.batches.create(
    requests=[
        {
            "custom_id": f"{case['id']}_{model}",
            "params": {
                "model": model,
                "max_tokens": 1024,
                "messages": [{"role": "user", "content": case["prompt"]}],
            },
        }
        for model in MODELS
        for case in CASES
    ]
)
```

Case r041 sent to Haiku 4.5 is labeled `r041_claude-haiku-4-5`. Including the model keeps all 150 labels unique, as a batch requires.

**Collecting.** Results may arrive in any order, so the script files each one under its label. It prints `request_counts` before any scoring and stores a message only for requests that succeeded.

```python
batch = client.messages.batches.retrieve(batch.id)
print(batch.request_counts)

answers = {}
for result in client.messages.batches.results(batch.id):
    if result.result.type == "succeeded":
        answers[result.custom_id] = result.result.message
```

A complete run leaves 150 entries in `answers`.

**Cost.** As of August 2026, one pass through the 50 cases with the Batch API cost $0.0234 on Haiku 4.5, $0.0650 on Sonnet 5 and $0.1716 on Opus 5, or $0.2600 for all three. The standard prices were $0.0468, $0.1301 and $0.3432, which add up to $0.5201.